**My call already passes `output_config` to set `effort`. On the Python SDK 1.x, how do I add the JSON schema that used to be in `output_format`?**

Put it in the same `output_config`, under the `format` key. In `anthropic` 1.x, a dict `output_format={"type": "json_schema", ...}` is replaced by `output_config={"format": {...}}`. When a call already passes `output_config`, merge the two so that `format` sits alongside `effort`.

```python
# 0.x
client.beta.messages.create(
    ...,
    output_config={"effort": effort},
    output_format={"type": "json_schema", "schema": Order.model_json_schema()},
)

# 1.x
client.beta.messages.create(
    ...,
    output_config={
        "effort": effort,
        "format": {"type": "json_schema", "schema": Order.model_json_schema()},
    },
)
```

Here `Order` is a Pydantic model and `effort` holds the value you already send. The schema dict itself moves over unchanged.